Someone who wants to know how Claude Opus 5.5 improves on Opus 5.0 can find that comparison in a recorded Anthropic webinar. The same session addresses making Opus 5.5 a daily driver, meaning the model a person uses for regular work, and it takes up the question of setting ambitious goals with Claude. Anthropic offers the recording on demand on claude.com under the title "Opus 5.5 for Work."